**Reference card: where each shell's `ant` completion script goes**

Completion scripts for bash, zsh, fish and PowerShell come with `ant`, the CLI for the Claude API. One pattern generates all of them, `ant @completion <shell>`, and the shells differ in where the generated script is sent.

Since the scripts are produced by the `ant` binary, first verify that the CLI is installed by running `ant --version`. If it was installed with the curl installer and needs updating, run `curl -fsSL https://platform.claude.com/install/ant.sh | sh` again.

| Shell | Shell argument | Destination |
|---|---|---|
| bash | `bash` | `/etc/bash_completion.d/ant` |
| zsh | `zsh` | `${fpath[1]}/_ant` |
| fish | `fish` | `~/.config/fish/completions/ant.fish` |
| PowerShell | `pwsh` | `Invoke-Expression`, or `$PROFILE` to persist |

**bash and fish** each take a single redirect into a file:

```bash
ant @completion bash > /etc/bash_completion.d/ant
ant @completion fish > ~/.config/fish/completions/ant.fish
```

**zsh** has a follow-up step. After writing the file, restart the shell or reload completions with the second command:

```bash
ant @completion zsh > "${fpath[1]}/_ant"
autoload -U compinit && compinit
```

**PowerShell** departs from the pattern in two details. The word `@completion` is wrapped in quotes, and the shell argument is `pwsh`:

```powershell
ant '@completion' pwsh | Out-String | Invoke-Expression
```

To have completion in later PowerShell sessions as well, append the script to the profile:

```powershell
ant '@completion' pwsh >> $PROFILE
```